Blank Metal's scheduling automation in Claude Cowork first places holds on team calendars for times offered to a client. Once the client chooses one and the team tells Claude, Claude finalizes the right time, invites the client, adds a Zoom line and deletes all the other holds. Chief Revenue Officer Elli Rader told Anthropic that she started it as a Cowork task. It began giving errors after a couple of weeks, Claude suggested turning it into a project, and she did so.